`linkedin-founder-point-of-view` drafts an evidence-led thought-leadership post for a LinkedIn personal profile. It is one of 12 skills in LinkedIn Posts Skills - Automations.app, a Claude marketplace plugin. As its listing describes it, the post comes from the author's real experiences or from opinion that is clearly attributed.